**How do I see which Skills my Claude API workspace has? And only the ones we uploaded?**

Call `client.skills.list()` in the Python SDK. With no filter it returns every Agent Skill your workspace can use, covering Anthropic's pre-built Skills as well as your custom ones. Each item carries an `id`, a `display_name` and a `source.type`. To narrow by skill type, pass the `source` parameter, where `"custom"` keeps just your uploads:

```python
import anthropic

client = anthropic.Anthropic()

for skill in client.skills.list():
    print(f"{skill.id}: {skill.display_name} (source: {skill.source.type})")

custom_skills = client.skills.list(source="custom")
```